**Which stack do I delete to end Anthropic's access?**

Check the deploy command you ran when you set up your Amazon S3 bucket for Enterprise Frontier Safeguards (in beta) with CloudFormation, because it contains the name. Removing that stack takes away Anthropic's access but keeps your bucket and its key. Do it as the final retirement step, after the storage destination is deleted or your Anthropic account team gives the word. A setup with fixed role names uses `anthropic-storage-<organization ID>`; otherwise the stack is `anthropic-storage-<RoleDigest>`.